**Q: How can I tell from the compliance logs that an agent proxy policy stopped applying to some of our Claude Code sessions?**

One event to look for is `ccr_agent_proxy_profile_unbound` in the Compliance API feed (`GET /v1/compliance/activities`). It records that a Claude Code agent proxy profile, a reusable bundle of access policy that administrators bind to parts of the organization, was unbound from a scope. Unbinding removes the profile's policy from Claude Code sessions in that scope. Three fields say what happened:

- `profile_id` names the profile that was unbound, for example "capp_01HX...".
- `scope_id` identifies the scope it was unbound from.
- `scope_kind` gives the kind of scope: "organization", "environment", "account" or "agent".

Deleting a profile is recorded as a different activity, `ccr_agent_proxy_profile_deleted`.